**What do I ask our Google Cloud org admin to allow?**

*Need the exact string for a ticket. We want risk detection on self-hosted Claude Managed Agents with Claude Models on Google Cloud (Google managed). A sister team uses Microsoft Foundry. Same thing for them?*

Ask for this value to be allowed:

```
publishers/anthropic/models/claude-haiku-5-5:structured_outputs
```

It goes in this organization policy:

```
constraints/vertexai.allowedPartnerModelFeatures
```

The Microsoft Foundry team has a different step. If their deployment's name differs from the model ID, they must map the model ID. That mapping step applies only when the two names differ.